The "Quick Prod Checklist" is part of the deployment troubleshooting guide in the team-chat skill of the Zoom plugin, a partner-built Claude plugin in Anthropic's knowledge-work-plugins repository. Two of its items concern OAuth URLs for a Zoom Team Chat integration in production. The first says to confirm that the token endpoint is `https://zoom.us/oauth/token`. The second says to confirm that the user OAuth authorize URL is `https://zoom.us/oauth/authorize`.